**`BetaToolUseCaller`**

`BetaToolUseCaller` records which party invoked a tool call in the Claude beta Messages API: the model directly, or a server tool on its behalf. It is a union of three types:

```
BetaToolUseCaller = BetaDirectCaller or BetaServerToolCaller or BetaServerToolCaller20260120
```

Tool use blocks, the blocks of type `tool_use` that represent a tool call, expose it through their `caller` field. The field is optional, so a block may come without it.